Suppose you try to install a Claude Code plugin and the error talks about a missing catalog rather than about the plugin. This happens because plugin errors originate in whichever stage failed, which can differ from the command you entered. The catalogs that Claude Code draws plugins from are called marketplaces, and an absent marketplace is one reason an install stops. Diagnose such a message by the stage behind it, here the step of adding a marketplace.